Who switches a disabled Claude Compliance API key back on, and where? For a key that works across all organizations under a parent organization enrolled in Centralized Management, the job falls to a parent organization owner, who uses the API keys page of admin.claude.com (`admin.claude.com/api-keys`). Otherwise the key type decides. A Console Admin API key is re-enabled at `platform.claude.com/keys/admin-keys`, the Claude Console's Admin keys page. For a Compliance Access Key, open **Organization settings** in claude.ai and choose **API**, which is the API settings page at `claude.ai/admin-settings/api-access`.